**Under which system prompt setups does Claude Code give Claude Opus 5 delegation guidance automatically?**

Exactly one: the `claude_code` system prompt preset. On Claude Opus 5, Claude Code adds a delegation instruction of its own only when you use that preset. If your harness supplies a custom system prompt, or omits the system prompt altogether, Claude Code adds no such instruction, and writing one is your job.

It is worth doing, since Claude Opus 5 hands work to subagents more readily than prior models. A suitable instruction opens like this:

```text
Delegate to a subagent only for large tasks that are genuinely independent and parallelizable, such as a wide multi-file investigation.
```

It then rules out delegating small work or self-verification and asks the model to keep spawn counts low.